# Why the `tools` array stays fixed during a Claude Fable 5.2 conversation

Claude Fable 5.2 and Claude Mythos 5.2 tie each thinking block to what came before it. When a request sends a block back, the API runs a prefix check over the `system` prompt, the `tools`, and all earlier messages. If something changed, the request gets a 400 error. The history therefore has to be append-only, and `tools` is part of it.

Small edits count. With the advisor tool (beta), the advisor's `model` is a field in the tool definition, so pointing it at a different model edits `tools`. A conversation that already holds thinking blocks fails the check on its next request. The clean approach is to switch advisors in new conversations. The alternative is to send the `thinking-binding-controls-2026-08-01` beta header and let the API discard the affected blocks:

```json
{
  "thinking": {
    "type": "adaptive",
    "block_binding": {"prefix_mismatch_behavior": "drop_block"}
  }
}
```

Dropping blocks can raise output tokens, so this setting is a temporary measure.

An agent that needs different tools partway through has a better route. Mid-conversation tool changes (beta) add or remove tools in a `role: "system"` message and leave `tools` untouched. For Claude Fable 5.2, the header is `inline-tools-2026-09-15` on four platforms: the Claude API, Claude Platform on AWS, Claude Models on Google Cloud (Anthropic managed), and Microsoft Foundry. Changes that name a tool by reference can use `mid-conversation-tool-changes-2026-07-01` on the platforms that support that header.

Growing histories raise a related problem, since removing old messages is also an edit. Compaction on demand (beta, `compact-2026-09-04` header) lets you decide when older turns are replaced with a summary. Check model and platform availability for each of the two features separately.